Telling the Claude API which registered OIDC identity provider to archive takes one string in the URL: the issuer's ID, placed between `/v1/organizations/federation_issuers/` and `/archive`. That path parameter is called `federation_issuer_id`, and Archive Federation Issuer has no other path parameter. A request may additionally carry the optional string header `anthropic-version`, for example `anthropic-version: 2026-10-21`.